Access that a user has given Claude to an outside service is not permanent and can be withdrawn whenever the user chooses. There are two ways to end it. One is on the service's side, in that third-party service's security settings. The other is inside Claude, where the user disconnects the service's connector under Customize > Connectors.